# Classifying and Measuring History Edits Under Preserved Thinking

On Claude API models with preserved thinking, such as Claude Fable 5.2 and Claude Haiku 5.5, the `signature` of each `thinking` block records the `system` prompt, the `tools` and the messages that came before it. An application that rewrites any of these between requests invalidates the reasoning after the edit. Auditing such an application has two stages: cataloguing the edits and measuring their effect.

## The catalogue

Each edit gets four entries: the cause in the API's own words (the `pattern`), the place in the code that makes the edit, the class of traffic it affects, and whether it is deliberate or accidental. A compaction that the product depends on is deliberate, and so is a reset that the user invokes to begin a new conversation. A timestamp that nobody needed in the system prompt is accidental, as is a plugin that lands inline on request 2.

That last entry decides the remedy. Accidental edits are deleted. A deliberate edit is rewritten in append-only form, meaning that it adds to the conversation without altering what was already sent. Where no append-only form exists yet, the edit is measured and a decision follows from the result.

## The measurement

Comparing consecutive requests on the client has limits. A diff cannot see media bytes behind a URL or request parts absent from the capture, and it may flag changes that the API tolerates. Only the API's response is ground truth.

To get that response, every request in a test slice sends the beta header `anthropic-beta: thinking-binding-controls-2026-08-01` and explicitly sets `thinking.block_binding.prefix_mismatch_behavior` to `drop_block`. This combination enforces the check on each request and adds the report to the response.